Users of a grant-writing assistant report two problems. Some sessions on large applications grow too long to continue. Others still run, but the suggestions late in the session are weaker than those at the start. The assistant sends the full history to the Claude API on every turn.

Both symptoms come from conversation length, and compaction addresses both. Compaction is a Claude API feature, in beta, that replaces older turns with a summary written by Claude on the server. It keeps a long conversation or agent task inside the context window. It also keeps the active context small, which matters because response quality degrades as a conversation grows.

To add it, the developer starts with compaction on demand, recommended wherever it is available: send the beta header `compact-2026-09-04`, use the top-level `compaction` parameter, and put the returned block first in `messages` in place of the summarized turns.